`with client.messages.stream(...) as stream:` is how the Anthropic Python SDK's streaming helper for the Claude API is opened: it is a context manager, and the reading happens inside the block. The low-level `client.messages.create(..., stream=True)` is written differently, as the iterable of a `for` statement.

```python
messages = [{"role": "user", "content": "Write a haiku"}]

with client.messages.stream(
    model="claude-opus-5-6", max_tokens=64000, messages=messages
) as stream:
    for event in stream:
        print(event.type)

for event in client.messages.create(
    model="claude-opus-5-6", max_tokens=64000, messages=messages, stream=True
):
    print(event.type)
```

The second form does no final-message accumulation.